# How Git Remotes Shape What /ship Does in Claude Code

In Claude Code, `/ship` opens a pull request or merge request on GitHub, GitLab, Bitbucket, or Azure DevOps. Claude reviews the change and keeps working on the request from your session, which is called a watch. `/steward` starts a watch on a request that is already open. Several problems with these commands trace back to the remotes in your checkout.

**A github.com remote decides the host.** When any remote points at github.com, `/ship` and `/steward` handle the checkout as a GitHub one. If your project lives on GitLab, Bitbucket, or Azure DevOps and a message mentions `gh` or GitHub, list the remotes, and drop the github.com one if you don't need it:

```
git remote -v
git remote remove upstream
```

**A redirected address can break the connection.** On those three hosts, `Couldn't reach` or `didn't answer, or it has no branches yet` can mean that the host redirects your remote's address. Run `git ls-remote <remote>`. If the output shows `warning: redirecting to` and an address, pass that address to `git remote set-url <remote>` and run `/ship` again. Without that warning, follow any steps in the message or push the branch yourself.

**An SSH host alias can stop the commit silently.** With a gitlab.com, bitbucket.org, or Azure DevOps remote written through an SSH host alias, `/ship` can move on to the review, commit nothing, and show no `/ship didn't commit or push` message. Change the remote to its `https` address first, ending in `.git` on GitLab, then push the branch yourself.

**A GitHub fork needs a second remote.** From a fork, you push the branch and open the pull request yourself before running `/ship`. A watch starts only if the checkout also has a remote for the repository that receives the pull request.